Price has no bearing on how you describe an AWS account or a Google Cloud project while linking it in Anthropic's Verification Portal. Imagine a no-cost study app that anyone can sign up for. Its users are outside your business, and that fact decides the answer. If the portal asks what the account is used for, select **Customer use** rather than **Internal use**, even though the app brings in no payment. A later correction has to go through Anthropic support.